**Glossary: five terms behind the memory tool's data handling status on Claude Platform**

**Memory tool.** A Claude Platform tool through which Claude creates, reads, updates and deletes files under `/memories`, so that information carries over from one conversation to the next without sitting in the context window.

**Client-side.** The way the memory tool runs. Claude asks for a file operation and the developer's application performs it on storage that the developer operates. The memory tool's entry for zero data retention rests on this point, and its details read: "Client-side memory storage where you control data retention." How long a memory file lives is therefore the developer's decision and not the platform's.

**Zero data retention (ZDR).** One of two data handling categories in which the memory tool has a status. The tool is eligible, so a developer who needs ZDR can use it. The eligibility comes with an exception: restrictions apply to Covered Models.

**Covered Models.** The group of models named in that exception. Holding memory files on one's own infrastructure does not remove the restriction, and ZDR eligibility stays limited when a request uses one of these models.

**HIPAA status.** The second category. Here the memory tool is marked "Eligible", and nothing else is attached: no qualifier and no further details. The Covered Models restriction is written against zero data retention only.

Both statuses apply to one kind of call, a request to the `/v1/messages` endpoint that includes the `memory` tool. For such a request the summary is HIPAA eligible, and ZDR eligible subject to the restrictions for Covered Models.